The Justworks Official MCP Server connects a Justworks account to Claude and includes four payroll tools, meaning named operations it offers to Claude for payroll data:

```
list_payrolls
list_paystubs_by_payroll_id
get_paystub_by_id
list_fees_by_payroll_id
```

The names refer to payrolls, paystubs and fees. In its Claude marketplace listing, payroll history and paystubs both appear among the records that the server gives HR admins.